**Are custom tool calls and permission prompts two separate flows in Claude Managed Agents?**

*I've sketched two state machines and suspect I'm overbuilding.*

One sequence covers both. A Claude Managed Agents (beta) session can pause when the agent calls a custom tool, or when a tool call needs your confirmation under a permission policy. In either case:

1. The call arrives as an `agent.custom_tool_use`, `agent.tool_use`, or `agent.mcp_tool_use` event.
2. You check its `evaluated_permission` (`evaluatedPermission` in Java and PHP, `EvaluatedPermission` in C# and Go). A value of `ask` calls for a `user.tool_confirmation` event. Once a custom tool call is allowed, you run the tool and send a `user.custom_tool_result` event.
3. The session continues after every blocking call is resolved.